**I'm picking models for a `fallbacks` list. Which request features do all of them have to handle?**

For server-side fallback (beta header `server-side-fallback-2026-07-01`), check three features if your request uses them. Forced tool use must be accepted by each listed model. Async tools must be supported by each one too; default routing (`"default"`) handles this differently and passes over models that lack them. And each must support `system` messages.

That third check covers two features, because mid-conversation changes and per-message effort are both delivered as `system` messages. Claude Sonnet 5 doesn't support those messages, which rules it out of such a list. Claude Opus 4.8 has its own quirk: it disregards per-message effort and raises no error.